**Handover memo: taking ownership of our Claude Platform on AWS account**

You are inheriting the service that summarizes product reviews with Claude. It calls the Claude API through Claude Platform on AWS. Four things will come up while you own it.

*Watching consumption.* Open the Claude Console at platform.claude.com to see how much we use, what it costs and which workspaces exist. When traffic jumps after a product launch, look there first.

*Handling the commercial side.* Our subscription and billing sit in AWS Marketplace, which is the channel that AWS invoices us through. When someone asks how charges are priced, point them to the Claude Platform on AWS pricing, which includes the Claude Consumption Unit rates. Commercial terms such as negotiated discounts are arranged with our Anthropic account representative.

*Keeping the model current.* The model that we call will be retired at some point. Anthropic withdraws older Claude models regularly as safer and more capable ones are released. Review its list of API deprecations from time to time, because the list also recommends replacements, and plan the switch from there.

*Advising other teams.* Colleagues sometimes assume that our setup is Amazon Bedrock under another name. It is a different product. Anthropic operates our inference stack and is the data processor for the inputs we send and the outputs we receive, and AWS contributes authentication, IAM-based access control and billing. Should a team tell you that AWS has to be its sole data processor, our setup does not qualify. Send that team to Claude in Amazon Bedrock (`bedrock-mantle`), which AWS operates and which serves the Messages API at `/anthropic/v1/messages`. Features there follow the Amazon Bedrock release schedule.